Launching a dozen translation requests simultaneously, all with the same long style guide at the front, gives up the cache hits that the shared prefix could have earned on the Claude API. A better sequence sends one request alone, waits for its response, and releases the other eleven afterward. The reason lies in the timing rule of Claude prompt caching: until the first response starts, the cache entry is not available to be read.